An app receiving raw screen-share frames from the Zoom Video SDK can find out when the stream begins and ends from two values of the `RawDataStatus` type. `RawData_On` means that the raw data stream for the share started, while `RawData_Off` means that it stopped. The SDK passes these values to a method that the app overrides in its `IZoomVideoSDKRawDataPipeDelegate` subclass, as the Zoom plugin's screen-share guide shows:

```cpp
void onRawDataStatusChanged(RawDataStatus status) override
```